A knitting pattern assistant resends the same stitch glossary on every call, and its two maintainers disagree. One wants to choose precisely where the reusable part ends. The other would rather not track positions at all.

Prompt caching in the Claude Messages API supports both preferences through the `cache_control` marker. The explicit route attaches it to the last block of the stable prefix, meaning the opening part of the prompt that stays the same:

```json
"system": [
  {"type": "text", "text": "<stitch glossary...>", "cache_control": {"type": "ephemeral"}}
]
```

The automatic route sets `"cache_control"` at the top level of the request body, beside `model` and `messages`, and the API places it on the last cacheable block. Whichever they pick, `usage.cache_creation_input_tokens` and `usage.cache_read_input_tokens` in the response let them verify hits.